**A Zoom Video SDK for Web session in order**

This timeline places methods from the navigation guide in the Zoom plugin for Claude (anthropics/knowledge-work-plugins) along the life of one session.

**Before the session.** Work starts on the `ZoomVideo` module and its static members. An app can read the `VERSION` string, call `checkSystemRequirements()` for a `MediaCompatibility` result, and call `checkFeatureRequirements()` for `SupportFeatures`. It can list devices with `getDevices(skip?)`, run `preloadDependentAssets(path)`, and make local tracks with `createLocalVideoTrack(id?)` and `createLocalAudioTrack(id?)`. Calling `createClient()` yields the singleton `VideoClient`, referred to below as `client`.

**Entering.** The client's lifecycle methods are `init(language, assets, options)` and `join(topic, token, name, pass)`, both with the return type `ExecutedResult`. Event handlers are registered with `on(event, callback)`, which returns `void`.

**During the session.** Features are reached through getters on the client. Chat uses the `ChatClient` from `getChatClient()`: `send(message)`, `sendToUser(userId, message)`, `sendFile(file, receiverId)` and `downloadFile(fileUrl, ...)`. A second messaging object, the `CommandChannel`, comes from `getCommandClient()` and has `send(text)` and `sendToUser(userId, text)`. Cloud recording runs through the `RecordingClient` from `getRecordingClient()`, beginning with `startCloudRecording()`, pausing and continuing with `pauseCloudRecording()` and `resumeCloudRecording()`, and ending with `stopCloudRecording()`.

**Leaving.** `off(event, callback)` removes an event handler. `leave(end?)` takes one optional argument and returns `ExecutedResult`. Back on the `ZoomVideo` module, `destroyClient()` returns `Promise<void>`.